# Choosing a host for a Claude Code plugin marketplace

A Claude Code plugin marketplace is a catalog file named `marketplace.json` that lists plugins. To host it is to place the catalog where other people can register it with `/plugin marketplace add`, install the plugins it lists, and go on receiving your changes after you push them. Four kinds of host are available, and each asks something different of the user's machine.

**Choose GitHub** when your users have `git` installed. The command is the shortest of the four, and a private repository also requires that each user has been granted access.

```
/plugin marketplace add your-org/your-marketplace
```

**Choose another git host** (GitLab, Bitbucket, GitHub Enterprise Server or similar) when your code already lives there. Users need `git` and must be able to reach the host from their machine. Give them the complete URL, since Claude Code always reads `owner/repo` shorthand as github.com.

```
/plugin marketplace add https://gitlab.example.com/team/plugins.git
```

**Choose a hosted file** when you can serve the catalog from a web server. HTTPS access to the URL is the requirement, and `git` isn't needed for the catalog itself.

```
/plugin marketplace add https://plugins.example.com/marketplace.json
```

**Choose a shared directory** when everyone has read access to the same filesystem path.

```
/plugin marketplace add /Volumes/shared/claude-plugins
```

The shared directory suits authors who want to edit in place. Claude Code doesn't copy plugins whose source is a relative path out of a shared directory. It reads them where they sit, so an edit reaches users at their next session start or when they run `/reload-plugins`, with no update step and no version bump.

Users type all four commands inside a Claude Code session.